Claude Code lets Agent Skills use the network fully. A Skill running there has the same network access as any other program on the user's computer. Agent Skills are reusable, filesystem-based resources that give Claude workflows, context and best practices for a domain, and they can include scripts. This openness contrasts with the Claude API, where Skills cannot reach the internet, and with claude.ai, where user or admin settings can leave a Skill with full, partial or no access.